**Q: I'm new to skills. What is the "nudge" in discernment-nudge, exactly?**

It is a set of two or three follow-up questions, never more, that the user could send back to Claude. The discernment-nudge skill is one of the instruction folders in Anthropic's anthropics/skills GitHub repository, and it tells Claude to add these questions after a substantive answer that the user may act on, at most once per conversation. Each question has to reference something concrete from the answer just given. The skill names three such anchors: a number, a named step and an assumption.